Building an admin screen for her team's agent host, Amara wants to show everything the agent is currently watching. She searches for a server call that returns the active subscriptions and finds none.

In MCP Events (`io.modelcontextprotocol/events`, a Beta extension of the Model Context Protocol), that call does not exist. The client owns its list of subscriptions, and no server method lists them. The `events/list` method answers a different question: it returns the event types that a server offers, not what a client has subscribed to.

Amara's host therefore keeps its own record of each subscription, with the event name, the arguments and the latest cursor, which is the stored position in the event stream. Her admin screen reads from that record. Because the client holds the list, it can rebuild the server-side state at any time.